A subscriber who paid for a year of Claude Pro may still hold a balance larger than the Max price when deciding to switch plans. Where the annual Pro balance exceeds what the chosen Claude Max plan costs, the remaining balance is kept as a credit on the account. That credit goes toward the person's later subscription costs.